While auditing the wheel builder in claude-agent-sdk-python, a new team member notices that one command-line option lets the build skip the recorded version entirely. She wonders whether she has found a bug that could let an unpinned tool slip into a release.

The option is `--cli-version <v>` on `build_wheel.py`. Normally `build_wheel.py --skip-sdist` reads the pinned CLI version, stored as `__cli_version__` in `_cli_version.py`, before chaining into `download_cli.py`. Passing `--cli-version <v>` bypasses that pin. The repository's `verify` skill describes the bypass as an "intentional escape hatch" and notes that the release workflow does not use it. So the behaviour she found is deliberate. When she tests how the build reacts to a broken pin, she leaves the option off, since with it the pin is bypassed.